D&B Hoovers for Claude is a connector built for five kinds of work: prospecting, account planning, sales research, revenue operations and solution engineering. Its Claude marketplace listing says the connector helps teams "move from signal to insight to action faster," and it names AI-powered workflows and trusted commercial intelligence as the means of doing so.